**Q: The Claude Code HIPAA example has a second file for MCP. What's it for, and is there anything in it I shouldn't touch?**

That file is `managed-mcp-hipaa.json`, and its job is to turn MCP off. You deploy it under the name `managed-mcp.json` and place it beside the settings file, which is `settings-hipaa.json` deployed as `managed-settings.json`.

One instruction covers its contents: keep the `mcpServers` key. If you edit the file before rolling it out, that key has to remain. The two files together make up the HIPAA settings example in the anthropics/claude-code GitHub repository, a sample for organizations that want to limit how session content can leave a developer's computer.